`AnthropicAWS` is the Python SDK client for Claude Platform on AWS, and it is in beta. It sends Messages API requests through `client.messages.create`. With `AWS_REGION` and `ANTHROPIC_AWS_WORKSPACE_ID` set in the environment and credentials available, it needs no constructor arguments. This request greets Claude Opus 5.6:

```python
from anthropic import AnthropicAWS

client = AnthropicAWS()

message = client.messages.create(
    model="claude-opus-5-6",
    max_tokens=1024,
    messages=[{"role": "user", "content": "Hello!"}],
)
print(message)
```